**We're drafting change-management tiers and would like a fast lane for low-risk edits to production Agent Skills, such as rewording a few lines in `SKILL.md`. What's the recommended threshold?**

The recommended practice has no lighter tier. Every update to a production Agent Skill counts as a new deployment, whatever its size, and two gates apply.

One gate is a full security review: reading all content in the Skill directory, checking that scripts do what the Skill claims, and looking for adversarial instructions, network calls and hardcoded credentials. The other is the full evaluation suite, which should run and pass before the new version is promoted. A rewording edits the instructions that Claude follows, so it goes through both gates. Keep production pinned to the current version until the update clears them.